**What does the first line of input look like for a self-hosted Agent Proxy request hook? I want to match on host.**

The hook, the executable named `request`, reads an HTTP/1.1 request line on standard input with the target in absolute form, meaning scheme, host, and port are all spelled out:

```
GET https://git.example.com:443/org/repo/info/refs?service=git-upload-pack HTTP/1.1
```

For matching, the host is lowercase and has no trailing dot. An international name appears in punycode, the form with `xn--`, so write your rule against that spelling. The query carries its real values. That includes redacted parameters, the ones whose values the self-hosted Agent Proxy hides in the checks it sends to Anthropic.